**Surely an accurate word-for-word translation is all an onboarding email needs. Why would I tell Claude anything more?**

Accuracy of wording is often only part of the job. Effective communication often requires cultural and regional awareness beyond pure translation, so considering cultural context is one of the best practices for multilingual work with Claude. In practice, think about who will read the email and where, then share that in the prompt. Instead of only `Translate this email from English to Portuguese`, you could add that the readers are new customers in Brazil and that the message should suit that audience. Keep the other multilingual practices in place too: state the input and output languages explicitly, and submit text in its native script.